`IfNotPresent` is the `image.pullPolicy` value required by Kubernetes clusters that preload images on their nodes, when self-hosted Claude Managed Agents is upgraded from 0.16.0 or earlier. The setting goes in every sandbox values file, such as `cma-values.yaml`, and not only in one of them. Sandboxes don't start if it is missing.

```yaml
image:
  pullPolicy: IfNotPresent
```